**Q: My subagent's `MEMORY.md` has gotten long. I assume Claude Code feeds it the entire file each run?**

Only the top of it. When the subagent runs, Claude Code loads the first 200 lines of `.claude/agent-memory/<agent-name>/MEMORY.md`, capped at 25KB, into the subagent's system prompt. Content past either limit isn't part of that load. The file is an index of the notes the subagent has saved, in the same format as the main session's auto memory index, and the subagent creates and updates it itself. This memory directory exists for subagents with `memory: project` in their frontmatter while auto memory is on.